Fallback credit is what a developer redeems when writing their own retry after a Claude API refusal, the response to a request that a safety classifier declined. Redeeming it avoids paying for a second cache write. A hand-written retry suits apps that need custom logic, and it stands as the alternative to server-side fallback and client-side fallback, both in beta. The trade-off is that the developer writes the code.